A nonprofit's grant-drafting tool runs on Managed Agents, where an agent makes its own model calls in a loop. The developer wrote custom retry logic as a function around her SDK client's requests and hopes it will also retry the model calls the agent makes while drafting.

It will not reach them. That function is Anthropic SDK middleware, code that runs before the HTTP client sends a request and after the response returns. With Managed Agents, middleware runs on the calls her SDK client makes to the Managed Agents API. The model calls inside the agent's loop are invisible to it, so it cannot retry, log or time them.

She can keep the function for her application's own API calls. Middleware support for Managed Agents is in beta, on the Claude API, Claude Platform on AWS and Claude Models on Google Cloud (Anthropic managed).